**Q: My Claude Code plugin is the whole marketplace repo (`"source": "./"`). It needs one git submodule, yet all of them got fetched. Bug?**

This is expected. In Claude Code v2.1.295 or later, a plugin at the marketplace root gets every submodule or none. All are fetched as soon as one of these points into any submodule:

* A root directory holding plugin components, such as `skills/`, `hooks/`, or `bin/`.
* A path in the plugin's marketplace entry, in its `plugin.json`, or in a config file such as `.mcp.json` or `hooks/hooks.json`.
* A symbolic link committed to the repository.
* A submodule's path, such as `vendor/tool`, written in a config file or in a file under a component directory.

A text mention is therefore enough to trigger the full fetch. Marketplaces added with `--sparse`, or with `sparsePaths` set, fetch no submodule.